**Comparing results with and without a skill**

A backend developer wrote code review instructions for Claude. To see their effect, he has been running every prompt twice by hand, once with the instructions and once without, with a stopwatch beside him.

`skill-creator`, a skill from Anthropic for writing and testing other skills, handles this comparison in Cowork and Claude Code. His instructions are a custom skill, a `SKILL.md` file in a folder. In those two products, `skill-creator` runs the skill on test prompts he agrees on and also:

- runs the same prompts without the skill as a baseline
- runs everything in parallel
- adds pass rates, timing, and token counts so that he can compare the two

In Claude Code, he installs `skill-creator` as a plugin. Chat offers less: it works through the prompts one at a time and shows the results in the conversation.